**Unlisted Claude Tag agents are rejected and logged**

An agent whose subject (the identity in its token) is absent from the configured list gets turned away, and its verified subject is written to the log. Nothing beyond the listed subjects is accepted unless you change the configuration. This is the out-of-the-box behavior of the sample gateway provided for Claude Tag's federated agent access.